**Our compliant-device rule keeps blocking people on the Claude Microsoft 365 connector. Can I just change it to "compliant device OR MFA"?**

Don't use that as a workaround. When a member connects the Microsoft 365 connector for Claude, the stored connection carries a record of the device they connected from. In Anthropic's testing, the multi-factor authentication proof carries through that stored connection in the same way. A Microsoft Entra Conditional Access policy changed to "require a compliant device or multi-factor authentication" can therefore end up satisfied for every member, and the device requirement stops doing anything reliable. Members blocked with AADSTS53000 should instead reconnect from a device that meets the policy, using a browser signed in to your organization.